**Why does the Claude status page show nothing when I'm getting capacity errors?**

*Claude told me it couldn't respond because of capacity constraints, so I went to the status page expecting an incident. There's nothing listed. Are they just slow to update it?*

No, capacity issues are not posted there at all. A capacity constraint occurs when demand on Claude's infrastructure is high system-wide, and it counts as normal load management, not a technical problem. That is why status.claude.com won't list it. These constraints usually clear as demand patterns shift over the course of the day, so retry in a few minutes.